Suppose you ask Claude to adapt one of Anthropic's financial services plugins to your firm, for example by adding your terminology or adjusting workflow instructions. The outcome of those changes appears as a file card. One more step gets the customized version into your account, and that step is to select Save plugin.